Samir, a contractor scripting project setup for a manufacturer's Claude organization, sends a label named "region" and is told no such label exists. He can see one called "Region" and assumes they are the same.

To the Claude API they are different. The beta project tag error `unknown_tag_key`, returned with HTTP status 400, means a key in `tags` does not exactly match the name of one of the organization's tag keys, and the match is case-sensitive. A single lower-case letter is enough to trigger it.

Samir can check the exact names by listing the organization's tag keys, which come back newest first:

```
GET /v1/organizations/apps/project_tag_keys
```

He then copies the name, capitalization included, into `tags`. The error's `details` object is `BetaUnknownTagKeyErrorDetails`, carrying `error_code: "unknown_tag_key"`.